A new engineer at a game studio, Tomás, has inherited an agent that works on the team's code. He needs to know which repository it pulls in and which folder that code lands in.

The `anthropic_beta_deployment` data source in the Anthropic Terraform provider (public beta) answers both. A deployment binds an agent to what it needs to run, and its `resources` list shows what gets attached to each session. A `resources.github_repository` entry exposes three read-only attributes: `url`, the GitHub URL of the repository; `checkout`, the branch or commit to check out; and `mount_path`, the path in the container. When no path is set, `mount_path` defaults to `/workspace/<repo-name>`, so a repository named `level-tools` would land at `/workspace/level-tools`.

```terraform
data "anthropic_beta_deployment" "tools" {
  deployment_id = var.deployment_id
}

output "repo_url" {
  value = data.anthropic_beta_deployment.tools.resources[0].github_repository.url
}
```